Synthetic test prompts pass the new screening rules at an online tutoring company, but the developer suspects real staff requests to Claude look different and doesn't want false refusals on day one.

Shadow mode in Inference hooks (Claude Enterprise only) fits this tuning stage. The AI security server receives whatever the organization chose to check from live traffic and returns verdicts exactly as it would when enforcing. A deny blocks nothing, and the request proceeds to the model even when the server can't be reached. With **Validate tool calls** on, tool call frames arrive too, and no tool call is blocked.

One exception applies with **Check files** (beta) on: a few files are still refused, for example if Anthropic can't read the organization's settings. To start, set **Mode** to **Shadow mode** under **Failure handling** and turn on **Enforce verdicts**.